**Worked example: one pending deposit, searched two ways**

In the Claude Cookbook's Python notebook for a fraud-review agent on Claude Managed Agents, MongoDB Atlas holds 20 seeded transactions in the collection `coll`. One of them, `txn-review-struct`, is a pending 4950 USD cash deposit just under a 5000 reporting threshold.

Searching starts only after the indexes are ready. Because Atlas Search is eventually consistent, `ensure_indexes` builds any missing vector or Atlas Search index and waits until both answer queries and reflect the new documents.

```python
ensure_indexes(coll, dim=EMBED_DIM)
check = preflight(coll)
assert check["ok"], "Fix the preflight issues above before continuing."
```

The semantic query borrows the pending case's own stored embedding, which spares a call to an embedding API:

```python
query_doc = coll.find_one({"transaction_id": "txn-review-struct"})
hits = list(coll.aggregate(build_vector_pipeline(query_doc["embedding"], limit=3)))
```

`$vectorSearch` returned the nearest embeddings: `txn-struct-01`, `txn-struct-02` and `txn-struct-03`. The pending case is missing from its own results because `build_vector_pipeline` filters on `status` to decided cases only.

The keyword query uses `$search`, which ranks by BM25:

```python
hits = list(
    coll.aggregate(
        build_lexical_pipeline("cash deposit just under the reporting threshold", limit=3)
    )
)
```

Its matches were `txn-struct-01`, `txn-review-struct` and `txn-struct-02`. The pending case appears this time, since `build_lexical_pipeline` has no `status` filter and the case's text contains the searched words. Full-text search earns its place on keywords and phrases: an exact name, an ID or a code that an embedding would blur is matched as written in the text fields.